**Q: I'm rebuilding conversation history by hand for the Claude API's beta Messages endpoint. What does a tool call block need in it?**

A tool call sent in `messages` to POST `/v1/messages` is a `tool_use` content block, called `BetaToolUseBlockParam` in the beta API. Four fields are required: `type` set to `"tool_use"`, an `id` string, an `input` map holding the arguments, and the tool's `name`. The `id` must match `^[a-zA-Z0-9_-]+$`, so only letters, digits, underscores and hyphens are accepted. The `name` must be between 1 and 200 characters long.

```json
{
  "type": "tool_use",
  "id": "call_001",
  "name": "get_weather",
  "input": {"city": "Lisbon"}
}
```

You may also add `cache_control`, `caller` and `toolset_name`, but none of those three is mandatory.